**Does switching platforms take MCP support out of beta?**

Changing platform does not change the release status of Model Context Protocol (MCP) server support in Claude Managed Agents. It is beta on Amazon Bedrock, beta on Claude Models on Google Cloud (Anthropic managed), beta on Claude Platform on AWS, and beta on the Claude API. What does change is the setup on Amazon Bedrock, which has its own default permission policy and uses AgentCore Gateways rather than server URLs. The feature is called the MCP connector, and `managed-agents-2026-04-01` is its beta header.